`apiKeyHelper` is a Claude Code setting that runs a command of your own to produce the credential sent with model requests. The command goes through the system shell, which is `/bin/sh` on macOS and Linux and `cmd` on Windows. Claude Code takes the output and sends it in two headers, `X-Api-Key` and `Authorization: Bearer`. The setting suits dynamic or rotating credentials, such as short-lived tokens fetched from a vault.